Dana maintains two small scripts for Claude Code. One is a hook that pings her when Claude stops, and she wants it to know about work in the background. The other draws her status line, and she wants it to show the pull request she is working on without looking that up separately.

Claude Code 2.1.145 (May 19, 2026) supplied data for both. The input passed to Stop and SubagentStop hooks gained two fields, `background_tasks` and `session_crons`, which her hook script can read directly. The JSON input given to the status line gained GitHub repo and PR information.

One condition applies to the status line: the repo and PR information is included when detected. Dana's script should therefore handle input where it is absent. Older versions lack these additions, so she checks `claude --version` first.